# Code review: a nightly wrapper script for Claude Code 2.1.349

The script below launches a sandboxed `claude -p` job. The comments check it against Claude Code 2.1.349, released December 16, 2026.

```bash
export CLAUDE_CONFIG_DIR="$HOME/claude-config"
export CLAUDE_CODE_WEB_SEARCH_MODEL="$SEARCH_MODEL"
export CLAUDE_CODE_DISABLE_BACKGROUND_TASKS=1
claude -p "Run the nightly build and summarize failures"
```

**Line 1.** If this export moves into an environment that VS Code also uses, watch for a message. The release added a one-time notice in VS Code for the case where `~/.claude/CLAUDE.md` no longer loads because `CLAUDE_CONFIG_DIR` is set.

**Line 2.** Approved. This variable arrived in 2.1.349 and picks the model that both performs web searches and summarizes what they return.

**Line 3.** Please justify this one. The release let commands with a long `sleep` run on every provider instead of being blocked, shifting them to the background at their timeout or when a message was sent. `PostToolUse` hooks, which run after a tool call, then received little or no output from them. The variable avoids that gap, at the cost of turning off every background task.

That cost deserves attention for a long build. In `-p`, cloud and Agent SDK sessions, 2.1.349 allowed Claude to keep waiting for a long job, or resume it, after a background command hit its two-hour limit. It also let Claude restart a background command that was stopped for low memory.

**Line 4.** Check the host's shell. If it reads a startup file like `.zshenv` for every command, a Bash command that sets a variable and would run outside the sandbox was made to be refused in `claude -p`, whereas other sandboxed sessions asked first.